# From rough idea to finished work: Claude as a "thinking partner"

In November 2025, Anthropic offered an account of how good work gets made and where the Claude apps fit into it. Its article of November 20, 2025 reasoned that the best work starts as a rough idea and then takes shape through three activities: conversation, iteration and building. From this, Anthropic drew its description of Claude as a "thinking partner," meaning that Claude does not just answer questions but stays with users through the messy process of thinking and building.

The last of the three activities, building, has its own set of capabilities. When a user is ready to build, Anthropic wrote, Claude can run analysis. It can create polished documents, spreadsheets and presentations. It can also help the user prototype websites and interactive tools. All of this happens right in the conversation.

Part of the work also takes place in a web browser, and Anthropic's view was that a thinking partner stuck in one place is not useful. Claude in Chrome is the product that puts Claude in the browser. The tasks Anthropic assigned to it were handling forms, extracting data and automating repetitive steps.

The two sets of capabilities differ in where they operate. Analysis, files and prototypes are produced in the conversation, while forms, data extraction and repeated steps are handled in the browser through Claude in Chrome.